`pwiz-ai` is the repository into which Brendan MacLean moved all AI context for Skyline, the MacCoss Lab's protein analysis software. He keeps it separate from the codebase because context grows at a different speed than the code and applies to all branches and time points. Anthropic's article on his Claude Code workflow calls storing context in the same repository as the code a valid alternative, and says what matters is that context is versioned, maintained and available when needed.